A team building a support agent for a hotel chain wants it to carry notes from one conversation to the next. The prototype worked when the agent ran in a cloud environment. After they moved it to a sandbox on their own machines, every attempt to start a session failed immediately.

The cause is a limit of Claude Managed Agents on Claude Platform on AWS, the Anthropic-operated offering accessed through AWS. A session on a self-hosted environment can't attach memory stores, and one that includes a memory store is rejected when it is created. Cloud environments attach memory stores normally.

Staying on Claude Platform on AWS, the team can either run these sessions on a cloud environment or drop the memory store from the self-hosted session. If they need both together, first-party Claude Managed Agents allows memory stores on cloud and self-hosted environments alike.